**Timeline: Kindora from Personal Script to 328 Nonprofits**

Kindora is a grant prospecting platform for nonprofits, built on Claude and co-founded by Justin Steele. These dates follow Anthropic's customer case study.

**2024.** Steele co-founded Outdoorithm Collective, a nonprofit connecting urban families with nature experiences. Hundreds of families were waiting for trips while the bank balance stood at $30,000. Tools for finding funders proved prohibitively expensive or unhelpful, and a platform he paid $4,000 for produced 3,000 matches without meaningful filtering.

**First year of the prototype.** Steele had Claude Sonnet write the code for a Python prototype. Of 3,000 funder matches, it eliminated 90% as poor fits and left about 75 worth pursuing. He and Sally, his wife and Outdoorithm Collective's co-founder, applied to all of them and won eight grants worth $100,000 in total, mostly through cold outreach.

**April 2025.** After other nonprofit leaders asked Steele to run matches for them, he and co-founder Karibu Nyaggah, a business school classmate of 25 years, started building Kindora. They hired a developer to move the prototype toward a real product.

**July 2025.** Steele tried Claude Code. "We pushed 10 times more code than before, with fewer errors," he said. The working prototype became a launched beta in weeks.

**August 2025.** The beta launched, and 50 nonprofits signed up in the first week.

**Fall 2025.** By the end of the beta period, 200 nonprofits had joined.

**January through March 2026.** Monthly signups roughly doubled. The case study reported 328 nonprofits on the platform within months of the beta launch.